A public library's catalog chat gives every conversation its own session number. Wanting the Claude API to say what changed since the last call, its developer is about to send that session number as the reference point.

That is the wrong value. Cache diagnostics, the feature that compares consecutive requests to explain prompt cache misses, stores a lightweight fingerprint of each opted-in request and keys it by the response `id`. The field `diagnostics.previous_message_id` therefore takes the `id` of the previous response. In the Python SDK:

```python
r1 = client.beta.messages.create(
    model="claude-opus-5-6",
    max_tokens=1024,
    cache_control={"type": "ephemeral"},
    system=SYSTEM,
    messages=[{"role": "user", "content": "Summarize section 1."}],
    diagnostics={"previous_message_id": None},
)
prev_id = r1.id
```

The next request sends `diagnostics={"previous_message_id": prev_id}`. In a longer conversation, the app carries the latest response `id` forward on every turn.